At a film post-production studio, editors keep finished client projects, scratch exports and personal files side by side on their machines. The operations manager wants people to use Claude with the active project folders and leave the rest alone. He asks whether that boundary can be set once for everyone.

According to Anthropic's claude.com changelog, it can. The Claude Desktop admin controls let an organization's Owners limit which workspace folders people can use with Claude. An Owner sets this from Organization settings, the same place where the most-used Claude Desktop settings can now be set without a device management push.

The manager would need to be an Owner or ask one to apply the limit. Managing Desktop settings is in beta on Claude Enterprise.